**Environment key and dispatcher certificate: two separate expiry dates**

The environment key and the dispatcher's certificate are the two expiring credentials in a Kubernetes install of self-hosted Claude Managed Agents. The dispatcher is the component that polls the server for work and assigns each session a sandbox pod. An environment key, which polling processes use with the server, stays valid for 365 days. The dispatcher's certificate has a longer life of 825 days. Each one has its own renewal procedure, and each must be renewed before its own expiry date arrives.